Six million customers, served by 15,000 employees over a fiber network reaching about 12 million homes and businesses: these figures belong to Cox Communications, which a June 29, 2026 Claude customer case study calls the biggest private broadband provider in the United States. When the company decided to rebuild how it markets and sells, it worked with two partners in that effort, the AI model Claude and the strategic transformation partner Accenture.